An ad operations analyst, Priya, checks campaigns with a spreadsheet of yes/no columns and gets stuck when one ad is mildly wrong in one way and seriously wrong in another.

The rule engine in the Claude Cookbook guide "Content policy enforcement with Claude" lets several rules fire on one submission and still returns one decision. Each rule carries an action such as `flag` or `block`. In the guide's full evaluation run on synthetic samples, submissions that fired both kinds came out as `block`. The New Jersey sportsbook ad fired the flag rule `3.1b_text_coverage_medium` and the block rule `5.1_nj_gambling_helpline`, and it was blocked. Clean samples with no fired rules came out as `approve`. The guide's Python helper exposes both the decision and the rules that fired:

```python
v = evaluate(doc["rules"], f, s["context"])
print(v.decision, [r.rule_id for r in v.fired])
```